# Code review: a stepped load script for an MCP server

The pull request adds this MCP Inspector CLI command to measure a `search` tool at rising load:

```bash
mcp-inspector --cli <server> --method tools/call --tool-name search \
  --tool-arg query=mcp --load --load-steps 10,25,50,100 --load-duration 120
```

**Blocking: `--load-duration` is refused here.** `--load-steps` runs one stage per level, and each stage lasts `--load-step-duration` seconds. Neither `--load-duration` nor `--load-requests` can be combined with stages. Deleting the flag alone leaves the 10-second default, so set 30 seconds to keep the intended two minutes:

```bash
mcp-inspector --cli <server> --method tools/call --tool-name search \
  --tool-arg query=mcp --load --load-steps 10,25,50,100 --load-step-duration 30
```

That runs concurrency 10, 25, 50 and 100 in turn. The connections open once and are reused by all four stages.

**Blocking: the tool needs extra OAuth scopes.** A load run won't prompt for step-up. If the session lacks the scopes, every call fails and the challenge lands in `errorMessages`. Have the script's user run one plain `tools/call` of `search` first to grant them.

**Suggestion: a ramp for evenly spaced levels.** `--load-ramp <from>:<to>:<sec>` produces `sec / --load-step-duration` stages from `from` to `to`, both included. For instance, `--load-ramp 50:500:120 --load-step-duration 10 --load-step-by rate --load-concurrency 200` climbs from 50 to 500 calls per second over two minutes with 200 workers. It moves in stairs so that every level is measured and reported separately.

**Suggestion: open loop if you switch to rates.** Rate-driven load is closed-loop by default: scheduled starts with no free worker are dropped, which flatters a slow server's latency. `--load-open-loop` keeps the rate grid as the arrival schedule. It requires `--load-rate` or `--load-step-by rate`, so it can't be added to the concurrency command above.